The session-scoped file list in Managed Agents, which the Anthropic Java SDK fetches through the beta call `client.beta().files().list(...)` with `scopeId` set to the session ID, can trail the session slightly. Once the session goes idle, its output files may need a few seconds before they are listed. A list requested immediately at idle may therefore not yet show all of them.